A front-end developer at a game studio is building an admin screen that sorts his company's Claude roles into two groups: those that Anthropic supplies and those that the administrators control. His draft logic files anything not supplied by Anthropic in the second group.

The information lives in the `source` field returned by List RBAC Roles (`GET /v1/organizations/rbac_roles`), the beta Claude API endpoint that lists role-based access control roles for Claude Enterprise organizations only. `source` is an object whose `type` is `built_in` or `custom`:

```json
"source": {
  "type": "built_in"
}
```

His shortcut is unsafe, because more values of `type` may be added. Code should not treat every role that is not `built_in` as `custom`. He tests for each value explicitly and adds a third group for any value that his screen does not recognize.